A harness may move a `cache_control` marker between Claude API requests, serialize JSON keys in a different order, or change a request parameter that sits outside `system`, `tools` and `messages`. None of these counts as editing the conversation for the check that validates replayed thinking blocks on Claude Fable 5.2, Opus 5.5+ and the other models with preserved thinking. All three are on that conversation check's ignore list, and `prefix_diff.py` mirrors the list when it compares captured request pairs.